A project-management bot runs all of Claude's tool requests from one reply concurrently. Occasionally one request creates a board while another adds a card to it, and the card fails with "board not found" because creation hadn't finished. The developer is sketching her own retry queue.

The Claude API's tool-use flow already covers this case. When a call run in parallel fails because its prerequisite hadn't completed, return a `tool_result` with `is_error: true` and the natural error message. Claude will reissue the call on the next turn.

```json
{
  "type": "tool_result",
  "tool_use_id": "toolu_02",
  "is_error": true,
  "content": "Board not found."
}
```

She sends this error alongside the successful board-creation result in a single user message, with each block matched to its call by `tool_use_id`.